If auto-update passes over a Claude Code plugin because a different plugin's version constraint holds it back, version 2.1.118 began reporting that in two places: the Errors tab of `/plugin` and `/doctor`. Plugin authors got a release tool in 2.1.118 as well. For creating release git tags with version validation, they can run `claude plugin tag`.